Looking through saved responses from her legal-drafting prototype, Amara finds a block that holds only a long, unreadable string. She is tempted to shorten it or try decoding it before she sends the conversation history back to Claude.

That item is a redacted thinking block from the Claude Messages API. It has `type: "redacted_thinking"` and a single `data` string, which is opaque and encrypted, so Amara's code has nothing to read or interpret in it. When she includes the block in a later request, `data` must be passed back unchanged, exactly as the API returned it in the previous response.

```json
{"type": "redacted_thinking", "data": "<data exactly as returned by the API>"}
```

In practice, Amara makes sure her storage layer keeps the full string without truncating, re-encoding or reformatting it, and her replay code copies the value through untouched.